**The `messages` parameter**

`messages` is the body parameter of the Claude Messages API (`POST /v1/messages`) that holds the prior turns of the conversation. It is an array of objects, each with a `role` and `content`:

```json
[{"role": "user", "content": "Hello, Claude"}]
```

Claude models are trained on alternating `user` and `assistant` turns. If a request has consecutive `user` turns or consecutive `assistant` turns, they are combined into one turn. A single request may contain up to 100,000 messages.